**Design note: a progress display for Managed Agents outcome grading**

Our dashboard follows Claude Managed Agents (beta) sessions that work toward an outcome, meaning a deliverable that a separate grader scores against a rubric after each iteration. This note records what the display can show during grading.

**Data source.** No separate feed is needed. Outcomes add three event types to the standard session event stream, available through `sessions.events.stream` or `sessions.events.list`, where they sit among the ordinary `agent.*` and `session.*` events. We filter for these three:

| Event | Display |
|---|---|
| `span.outcome_evaluation_start` | "Grading round N" |
| `span.outcome_evaluation_ongoing` | Activity indicator |
| `span.outcome_evaluation_end` | Verdict and explanation |

**Round numbering.** The start event marks the moment the grader begins scoring, and it includes `outcome_id` and `iteration`. Because `iteration` counts from 0, the label adds one: an `iteration` of 0 appears as round 1.

**No live reasoning panel.** The ongoing event is a heartbeat that carries `outcome_id` while the grader runs. The grader's reasoning is opaque, so we can show that work is happening but not what the grader is thinking. We removed the reasoning panel from the mockups for that reason.

**Verdict card.** The end event arrives when the grader finishes one iteration. Its payload includes `outcome_evaluation_start_id`, `outcome_id`, `iteration`, `result`, `explanation` and `usage`. The card prints `explanation` and picks a badge from `result`, which has five values: `satisfied`, `needs_revision`, `max_iterations_reached`, `failed` and `interrupted`. That field also governs what the session does next.